Giving Claude guidance on how to respond through the Claude API takes an ordinary string and one more argument. In Python, the developer writes the guidance as plain text and hands it to the `client.messages.create` call that already carries `model`, `messages` and `max_tokens`. That string is called a system prompt, and the argument that receives it is named `system`.

```python
system = "You are a patient math tutor."

client.messages.create(
    model=model,
    messages=messages,
    max_tokens=1000,
    system=system
)
```